Other people read a rebalance rationale memo without the conversation that produced it, because it is a books-and-records item. The memo, like the drift analysis in the same file, is to carry the advisor's voice or no voice at all, with no "I", "me" or "my" standing for Claude. Only the file is bound by this; the closing chat message falls outside the rule. The requirement comes from the portfolio-rebalance-review skill of Anthropic's Claude for Financial Advisors plugin.